The `beta:agents create` and `beta:agents update` subcommands of Anthropic's `ant` CLI provision Claude Managed Agents agents directly, as a one-off alternative to syncing files with `ant apply`. Creation reads a YAML body on stdin, usually through a heredoc opened with `ant beta:agents create <<'YAML'`. A later change goes through the update subcommand:

```sh
ant beta:agents update --agent-id ... --version N
```

With these two subcommands, keeping track of the resource IDs is the developer's job. The `beta:` prefix makes the CLI set the right `anthropic-beta` header automatically.